**Q: The spinners and shimmering text in Claude Code bother me. Is screen reader mode the only way to calm them down?**

No, Claude Code has a dedicated setting for this. Set `prefersReducedMotion` to `true` in your settings:

```json
{
  "prefersReducedMotion": true
}
```

With that value, spinners, shimmer, and other animations are reduced or removed. Screen reader mode does much more, since it replaces the whole visual terminal interface with plain, labeled lines for tools such as VoiceOver and NVDA. If motion is your concern and you don't use a screen reader, `prefersReducedMotion` is the option to set.